Staying with a single, complete reply rather than a stream is allowed even when the Anthropic Go SDK estimates from `MaxTokens` that a Messages request could exceed 10 minutes. Otherwise the SDK returns `streaming is required for operations that may take longer than 10 minutes`, and a deadline on `ctx` changes nothing about that. What clears it is a non-zero `option.WithRequestTimeout()` given straight to the request or the client, sized to cover the response. The connection may still be dropped while idle, and response headers must arrive within 10 minutes under the default HTTP client.

```go
// params is an anthropic.MessageNewParams with a large MaxTokens
message, err := client.Messages.New(context.TODO(), params,
	option.WithRequestTimeout(8*time.Minute),
)
```